**When practice and AI policy disagree, one has to change**

A planned AI practice and a written AI policy that contradict each other should not both be left standing without comment. The report on such a conflict has to say which side moves. Typically that means bringing the practice into line with the policy, or revising the policy to a new position that is defensible. Claude gets this rule from the Resolution field of the direct query output in `policy-monitor`, a skill of the `ai-governance-legal` AI Governance plugin in anthropics/claude-for-legal:

```markdown
**Resolution:** [which one needs to change — usually practice adjusts to match policy,
or policy is updated to a defensible new position; never silently accept both]
```